A tool may return several hundred records, each loaded with approval chains, merchant details and receipt URLs, when the task needs only a filtered subset or a total. Passing all of that to the model would pollute its context. The better fit is to let Claude write code that calls the tool and then parses, filters or aggregates the output in the code execution environment. Large, metadata-rich data of this kind is a leading reason to choose Programmatic Tool Calling (PTC) in the Claude API.